Artifact admin settings exist on Claude Team and Enterprise plans, and they govern artifacts, the content that Claude makes and that members can edit and share. The settings control two things: which templates members can use, and who can share outside the organization. Anthropic's artifacts admin guide for Team and Enterprise plans explains where each setting is changed.